Unit testing a Dart class that depends on a complex external service, like an API or a database, calls for mock objects that stand in for the external dependency. With `package:mockito` and `build_runner`, one skill in the Dart and Flutter plugin for Claude both defines and generates those mocks. Its name in the plugin's skill list is `dart-generate-test-mocks`.